For life science results that can be traced, reproduced, and defended, Anthropic offers an application built to run next to the scientist's data and to cover every digital step of life science. That application, in beta, is Claude Science. Research is its intended use, and Anthropic states that clinical or diagnostic decision-making is not something it was designed for.